**The "Multiple Candidates Approach"**

The "Multiple Candidates Approach" is Strategy 2 for mitigating high-risk assumptions in the risk assessment skill of Anthropic's Bio-Research plugin. Its aim is to increase a project's likelihood of success by testing candidates in parallel. The skill gives three examples. A study of one kinase becomes a test of a panel of 10 kinases, the construction of one engineered organism becomes the building and testing of a library, and the pursuit of one therapeutic target becomes the pursuit of 3 related targets.